"You may be behind on something" would not help Priya, who owns a dog-grooming van. She skipped a tax payment during a slow stretch and needs to know precisely which one, how much, and what comes next.

For a missed quarterly estimated tax payment, the tax-season-organizer skill in Anthropic's small-business plugin tells Claude to give the amount and the date rather than a vague warning. The skill's own example wording, using the 2025 second-quarter date, is: "Q2 was due June 16 and I don't see a payment against it."

The skill also has Claude lay out two lines: one for what is late and one for the next scheduled payment. Catching up and paying the next installment are two decisions, so each gets its own figure.